**Q: People keep spinning up their own Claude accounts and Console orgs with company email addresses. Can we stop that?**

Yes, with the **Restrict organization creation** toggle. Owners see it under Security on the Organization and access page, but only once your organization's domains are verified, so finish domain verification first if the toggle isn't there. With the toggle on, users can't create new Claude or Claude Console organizations using any of your verified domains. The restriction includes personal accounts, so an employee can't create a new individual account with an address on one of those domains either.